`helm install` comes last in a first Kubernetes install of self-hosted Claude Managed Agents under `runc`, the standard container runtime. Follow the stack install until `cma-values.yaml`, the sandbox values file, is saved, and stop before the final `helm install`. Next, reserve the sandbox nodes, create the `runc` RuntimeClass, and name that class in the values file. Then run this from the top directory of the archive for your server's release:

```bash
helm install cma kubernetes/chart --namespace cma -f cma-values.yaml --wait
```